A developer building a budgeting assistant for small shops wants the agent to be good at spreadsheets. She searches her session-creation code for a place to hand over that know-how and cannot work out where it goes.

In Claude Managed Agents, this kind of know-how is called a skill: a reusable, filesystem-based resource of workflows, context and best practices that loads on demand. Attached skills belong to the agent definition rather than to the session. She lists them in the `skills` array passed to `client.beta.agents.create()`, shown here in Python:

```python
agent = client.beta.agents.create(
    name="Financial Agent",
    model="claude-opus-5-6",
    system="You are a financial analysis agent.",
    skills=[
        {"type": "anthropic", "skill_id": "xlsx"},
    ]
)
```

Agent creation is in beta and uses `managed-agents-2026-04-01`. The agent automatically uses an attached skill when it is relevant to the task at hand.